An operations manager at a publishing house remembers that one team's workspace has its own data retention setting, yet the organization report she just received shows no trace of it. She asks whether something was lost. The report was built from the Claude Compliance API endpoint `GET /v1/compliance/organizations/{organization_id}/settings`, and it is behaving as documented. Settings that report a compliance arrangement with Anthropic, such as API zero data retention for Claude Console organizations or Claude Code zero data retention for Claude Enterprise organizations, each say whether the arrangement is in place at the organization level. A retention setting on an individual workspace is not reflected. She can read the value as a statement about the organization, and it cannot tell her how that one workspace is set.